**Workflow versus workflow with checklist in Agent Skills**

A workflow is the form that a complex operation should take in an Agent Skill's instructions: clear steps in sequence. Writing it this way prevents Claude from skipping critical validation. For particularly complex workflows, Anthropic recommends a second element, a checklist that Claude copies into its response and checks off as it progresses. The steps define what must happen and in what order, while the checklist lets Claude and the developer both track how far the multistep work has come.